Marco handles the budget for a logistics company's engineering group. The team wants quicker responses from Claude Fable 5.2 and estimates a month of 10 million tokens sent to the model and 2 million tokens generated by it. He needs a dollar figure.

The quicker option is Fast mode, which Anthropic made available for Claude Fable 5.2 on November 9, 2026. It costs $16 per million input tokens, the text sent in, and $80 per million output tokens, the text the model produces. Marco multiplies each side by its rate: 10 × $16 is $160 for input, and 2 × $80 is $160 for output, for a total of $320. An output token costs five times as much as an input token at these rates. For that price, Fast mode speeds up Claude Fable 5.2's output by as much as 2.5 times.